An online marketplace generates product descriptions for its sellers in bulk. After a run, the developer finds that the requests for one large seller produced no descriptions. Those requests had been marked for the seller to pay, and the developer wonders whether someone was charged for the failures.

Nobody was. The marking belongs to Linked billing, the beta feature of Claude Platform OAuth that lets customers pay for an app's Claude usage through their own Claude organization. It doesn't work in Message Batches. A request in a message batch that's marked for the customer is refused: its result is `errored` with an `invalid_request_error`. Neither the seller nor the marketplace is billed for it.

To get the missing descriptions through a batch, the developer resends those requests as ones that the marketplace pays for, with `bill_to` set to `self` or without `billing_policy`.